The input to an advisor consultation in Claude Managed Agents (beta) is the primary thread's conversation so far. The advisor, a model that the primary thread consults for guidance, is sent that conversation on every consultation. As a session grows, so does the input, and a consultation late in a long session uses more input tokens than an early one. Prompt caching on the advisor's side happens automatically, and the `advisor` setting has no `caching` field. Amazon Bedrock has no advisor models.